# How to audit model-specific values before swapping Claude Opus 5.5 for another model

A pipeline built around Claude Opus 5.5 often holds numbers that are true for that model alone. Work through these steps before changing the model.

1. **List the prompt caching prices in use.** For Claude Opus 5.5, with base input at $4 per million tokens (MTok), they are $8 / MTok for a 1-hour cache write, $5 / MTok for a 5-minute cache write and $0.20 / MTok for a cache read. Mark them as specific to this model, along with the 512-token minimum length for a cacheable prompt.

2. **Look up the read percentage for the new model.** A cache read is priced as a share of base input, and the share varies.

   | Share | Models |
   | --- | --- |
   | 2.5% | Claude Mythos 5.1, Mythos 5.2, Fable 5.1, Fable 5.2 |
   | 5% | Claude Sonnet 5.5, Sonnet 5.6, Opus 5.5, Opus 5.6 |
   | 10% | Other models |

3. **Search for the header `output-300k-2026-03-24`.** This beta header allows up to 300k output tokens on the Message Batches API, above the 128K limit that Claude Opus 5.5 has on the synchronous Messages API. It is supported by Claude Haiku 5.5, Sonnet 4.6, Sonnet 5, Sonnet 5.5, Opus 4.6, Opus 4.7, Opus 4.8, Opus 5 and Opus 5.5. If the target model is not one of these nine, don't plan on 300k outputs.

4. **Find hand-typed limits.** The Models API lets a program query the limits and capabilities of Claude Opus 5.5, which gives the audit something to check those constants against.